Amazon Bedrock and Amazon Bedrock (bedrock-runtime) list different models for Resumable Messages, the Messages API beta that continues a paused Claude turn with a resumption token.

| Model | Amazon Bedrock | Amazon Bedrock (bedrock-runtime) |
| --- | --- | --- |
| Claude Fable 5.2 | Not listed | Listed |
| Claude Mythos 5.2 | Not listed | Listed |
| Claude Mythos 5 | Listed | Not listed |
| Claude Opus 5.6 | Not listed | Not listed |
| Claude Sonnet 5.6 | Not listed | Not listed |

Neither offering has the feature in AWS GovCloud.